**Pre-warm wrote 5,120 tokens to Claude's prompt cache, yet the next real request wrote its own entry. What are the usual culprits?**

Check two things in the `max_tokens: 0` request.

First, the position of the `cache_control` breakpoint. If it sits on the placeholder user message (the `"warmup"` text), the entry is keyed to that placeholder, and a follow-up carrying a real question won't hit it. Move the breakpoint to the last block that both requests share, usually the system prompt or tool definitions.

Second, the settings. The thinking configuration and `output_config.effort` are rendered into the prompt, so a pre-warm that uses different values from production can write an entry that real traffic never hits. Make them match. One catch: `max_tokens: 0` with extended thinking (`thinking.type: "enabled"`) is rejected with an `invalid_request_error`.